Six categories of measures are covered by the financial ratio skill in Anthropic's claude-cookbooks GitHub repository. In the order listed, they are profitability, liquidity, leverage, efficiency and valuation ratios, followed by per-share metrics. For every category the stated capability has two parts, calculating the figures and interpreting them. The custom skill for Claude that offers this coverage is named analyzing-financial-statements and titled "Financial Ratio Calculator Skill".